Marisol administers her company's Claude organization, and a team that shut down last quarter left behind a workspace full of documents that she has been asked to remove for good. She would like to do it from a script, the same way she handles the rest of her administrative cleanup.

Anthropic's Compliance API has an endpoint for this, called Delete project. It removes a Claude project for compliance purposes, and it is called with the HTTP method `DELETE` on this path:

```
DELETE /v1/compliance/apps/projects/{project_id}
```

Marisol replaces `{project_id}` with the ID of the project that she wants gone. One condition applies before the call can succeed: the project must have no attached chats. If conversations are still attached, the request is refused with a 409. Marisol therefore confirms that the old team's project has no chats attached, then sends the request.